**Q: If I enable `compaction_control` and don't pick a token limit, when does it kick in?**

At 100k tokens. According to the Claude Cookbook published November 24, 2025, the default `context_token_threshold` for `compaction_control` in the Anthropic Python SDK is 100k, described as a good balance for general long-running tasks. That means this configuration, used with `tool_runner`, summarizes and replaces the conversation history once usage exceeds 100k tokens:

```python
compaction_control={"enabled": True}
```

Set `context_token_threshold` yourself when your workflow calls for something else: lower for independent items processed in sequence, higher for tasks that depend on a lot of history. This applies to SDK-based compaction; Opus 4.6 users are pointed to server-side compaction, which needs no SDK-level configuration.